Whenever an alert about the cellar-tour booking agents lands on her phone, the manager of a vineyard has to dig through bookmarks for the console's address. The message itself offers nothing to tap. Her developer has been pasting the address into the team chat each time as a stopgap.

The alerts are emails from risk detection, which reviews agent sessions on a self-hosted Managed Agents server and flags high-risk ones. When they carry no link to the console, the fix is to set `console.url` and apply the change.

The value must be an `https` address made up of only the scheme, host, and port. Otherwise the server log reports `console.url is not an https URL` or `console.url carries a path`.